**`backend` in `anthropic_beta_bedrock_memory_store`**

`backend` is a read-only attribute of the `anthropic_beta_bedrock_memory_store` data source, part of the Anthropic Terraform provider (public beta). For a memory store, which is a named container for agent memories on Amazon Bedrock, it says where the store's memories are kept, and it never changes. The nested schema of `backend` has one attribute, `managed`, and the schema lists no fields for `backend.managed`.

```
backend (Attributes)
  managed (Attributes)
```